When a customer-owned storage bucket fails Anthropic's daily check, a handler for Claude API organization webhooks (beta) learns the bucket's identity and little more. It gets no cause and no workspace list, and the timestamp records the first delivery attempt, so it can't be logged as the check time. The event is `external_storage.failed`, with the bucket ID under `data.id` and that timestamp in `created_at`:

```json
{"type": "event", "id": "whe_...", "created_at": "2026-12-02T06:41:19.305127Z", "data": {"type": "external_storage.failed", "id": "estrg_...", "organization_id": "org_..."}}
```